Fatima, a backend developer at a travel site, is copying a security scan into her repository. Her other workflows use a bare one-line checkout, and she wonders whether she can simplify this one to match.

She should leave it alone. In the sample pull request workflow of the Claude Security plugin for Claude Code, the checkout step is marked to be kept as it is, and the scan step follows it:

```yaml
- uses: actions/checkout@v5
  with:
    ref: ${{ github.event.pull_request.head.sha }}
    fetch-depth: 0
    persist-credentials: false

- id: claude-security
  uses: anthropics/claude-plugins-official/plugins/claude-security
  with:
    anthropic_api_key: ${{ secrets.ANTHROPIC_API_KEY }}
```

The checkout sets `ref` to the pull request's head SHA, `fetch-depth` to 0 and `persist-credentials` to false. The scan step reads the Claude API key from the repository secret `ANTHROPIC_API_KEY`. Its optional inputs go under the same `with:` block.